A team porting a Claude agent from Ruby to Go still has a tool runner in the new language, but it can't carry over the client-side summarization setting. The same holds for a port to Java, PHP, C# or the Python SDK from v1.0 onward. Long conversations in those SDKs are managed with server-side compaction instead, because none of their tool runners supports `compaction_control`.